**Q: Can someone walk me through MCP's OAuth handshake in order? I keep losing track of who calls whom.**

A: For Model Context Protocol (MCP) servers on HTTP-based transports, the sequence is:

1. The client sends a request without a token and gets a `401` with a `WWW-Authenticate` header.
2. It fetches the MCP server's Protected Resource Metadata, which names trusted authorization servers.
3. It fetches the authorization server's metadata.
4. It identifies itself with a pre-registered ID or a metadata document.
5. It records the metadata's issuer and opens the authorization URL in a browser.
6. The user logs in and consents, and the redirect returns a code.
7. The client validates the redirect's issuer parameter, `iss`.
8. It exchanges the code for an access token.
9. It repeats the MCP request with the token.